An example, as `CLAUDE.md` in the anthropic-sdk-typescript repository defines it, is "a runnable program against a real backend." It uses only the public API, reads credentials and configuration from the environment, and has no debug output or workarounds. The contributor guide adds that a new public helper, meaning hand-written public code built on the generated client, usually comes with an example.